To see how much work a required review could have prevented, take the last 10 vulnerabilities found in your own code and have an agent review the pull requests that introduced them; the number caught is the answer. From there, trial the review in advisory mode on a few repositories, tune it until developers trust it, and make it a required check with logged exceptions. It should apply to every pull request, agent-written ones included, along with infrastructure as code and pipeline configuration. This is the fifth project in Anthropic's December 18, 2026 article "Seven security projects for defenders to start now."